**How to Connect the Merchkit Plugin to Claude and Control Its Access**

Merchkit is a product catalog offered as a plugin in the Claude marketplace. The steps below follow what Merchkit's listing states about setup and safe operation.

1. **Have a Merchkit account.** The plugin requires one.

2. **Connect with OAuth.** The connection takes one click. There is no API key to create, and none to paste.

3. **Decide the scope at connection time.** According to the listing, permissions are scoped when you connect. An agent that should only inspect the catalog can therefore be granted read-only access.

4. **Review each write before it happens.** Merchkit says that every write tool previews the exact change before applying it, and that nothing is written until you confirm. Read the preview, then confirm if the change is the one you intended.

5. **Revoke access when you want to end it.** You can do this anytime from Settings → API keys → Connected apps. The path runs through the API keys settings even though connecting the plugin involves no key.

Two further properties apply to all of the plugin's tools, by Merchkit's account. Every tool is workspace-scoped, and every tool runs the same validation as the Merchkit API.

For details beyond these steps, the full documentation for the plugin is at https://docs.merchkit.com/developers/mcp.